# Glossary: fields in a Claude text editor tool call and its reply

These terms appear when Claude uses the text editor tool through the Messages API. The tool is client-side, meaning that your application touches the files. The entries refer to this block, taken from a `claude-opus-5-6` response:

```json
{
  "type": "tool_use",
  "id": "toolu_01AbCdEfGhIjKlMnOpQrStU",
  "name": "str_replace_based_edit_tool",
  "input": {"command": "view", "path": "primes.py"}
}
```

**`stop_reason`**: A top-level response field. It has the value `"tool_use"` when Claude has called the tool.

**`content`**: The response's list of blocks. A brief `text` block may come first, with the `tool_use` block after it.

**`tool_use` block**: Claude's request for an operation, made up of `id`, `name` and `input` alongside its `type`.

**`name`**: `str_replace_based_edit_tool`, whichever of the four commands is in play.

**`command`**: The field in `input` that distinguishes the operations. Its value is `view`, `str_replace`, `create` or `insert`.

**`path`**: The location to act on. All four commands include it.

**`view`**: The command for reading. Pointed at a file such as `primes.py`, it examines the contents, either entirely or within a range of lines. Pointed at a directory such as `src/`, it lists what is inside.

**`tool_result` block**: The application's answer. After a `view` call on a file, the application reads that file and places the text in this block, within a `user` message.

**`tool_use_id`**: The field of `tool_result` that repeats the call's `id`, here `toolu_01AbCdEfGhIjKlMnOpQrStU`.

**Follow-up request**: The request that delivers the result. Besides the new `user` message, it contains the `tools` definition, the original prompt and the assistant turn that held the call.